Before any live traffic exists, a QA engineer named Farid needs a fake reply for unit tests of the code that looks up one agent thread. He has been guessing at key names and would like a fixture with a realistic outline.

The code under test calls Get Session Thread, a beta Claude API endpoint for Managed Agents at `GET /v1/sessions/{session_id}/threads/{thread_id}`. Its example 200 response has twelve top-level fields: `id`, `agent`, `archived_at`, `created_at`, `parent_thread_id`, `session_id`, `stats`, `status`, `type`, `updated_at`, `usage` and `workflow_run_id`.

In that example, `agent`, `stats` and `usage` are nested objects, and `created_at` and `updated_at` are timestamps such as `"2026-03-15T10:00:00Z"`. Farid builds his fixture with these twelve keys. The list reflects an example of the returned `BetaManagedAgentsSessionThread` object, so he treats it as a sample rather than a complete schema.